Henrik sells fishing tackle wholesale and has a simple question during his month-end close: how much did he invoice in total? He needs one figure, and pulling every invoice out of Zoho Books just to add them up seems wasteful.

A lighter route exists. The month-end-prep skill in Anthropic's small-business plugin notes in its Zoho Books reference that this setting returns count and totals only:

```
response_option=3
```

Sums come cheaper this way than from listing every document. The reference applies it to `list_invoices`, with `date_start` and `date_end` marking the month, to get the summed `total` of invoiced revenue. That sum feeds the stand-in used when an owner cannot export a Profit and Loss report: invoiced revenue minus expenses from `list_expenses`, always labelled "invoiced minus recorded, not a P&L".